A jewelry maker working alone wants to try asking questions about her Instagram numbers in chat. She has little budget for software and does not want to hand over card details for an experiment. If it works out, she might later add her shop and her ad account.

The listing for the Windsor.ai plugin in the Claude marketplace describes a free forever plan for 1 data source, with no credit card required. Instagram alone fits that plan.

Adding more sources requires a paid plan. The listing gives the starting price as $19/month, billed annually, for 3 sources. Her later setup of Instagram, Shopify and Meta Ads would be three sources, which matches that entry level. The "billed annually" condition belongs to the $19/month figure, so she should budget with that in mind.